**Q: We page through uploaded files by hand with `lastId()` and `afterId()` on `client.beta().files().list()`. A teammate says that's gone from the Java SDK. What replaced it?**

Your teammate is right for Anthropic Java SDK 2.59.0 (2026-08-27) onward. In that release, `client.beta().files().list()` began returning a `FileListPage` over a `FileListPageResponse` that has `data()` and `nextPage()`, and `FileListParams` began paginating with `page()` and `ids()`.

These took the place of `hasMore()`, `firstId()` and `lastId()`, which had been on both the page and the response, and of the `beforeId()` and `afterId()` parameters.

Manual pagination of the beta Files list therefore needs rewriting around `nextPage()` and `page()`. The `autoPager()` method was unchanged by the release, so code that iterates through files with it keeps working the same way.